**Q: Can I start changing admin settings for our Claude Cowork rollout now and handle planning as I go? Also, does security have to sign off before anything else begins?**

Hold off on the settings. In an enterprise Claude Cowork rollout, complete the planning and prerequisite steps before touching any admin console. Those steps include assembling the rollout team, planning the Claude Desktop app installation, choosing an org architecture, and confirming endpoint and network prerequisites.

The security review doesn't need to come first. It can run in parallel with the other steps, so your security team can work through its review while you proceed with the rest of the technical setup.